Bash-first design is the recommended starting point for the tool surface of a Claude API agent, meaning the set of tools Claude may call. The agent begins with a bash tool, since shell commands cover the widest range of actions. An individual action moves into a dedicated tool of its own only when the harness, the developer's code that handles Claude's tool calls, needs to do one of four things with it: gate it, render it, audit it, or run it in parallel.